**Q: My monitor treats a null `sync_status` as a failed sync, and it keeps flagging our uploaded-plugins marketplace. What am I missing?**

Null doesn't signal failure. In the response from `GET /v1/organizations/plugin_marketplaces`, part of the Claude API's beta Plugins API for Claude Enterprise organizations, `sync_status` reports the outcome of a marketplace's most recent synchronization, and it stays null until a synchronization is first attempted. A `manual` marketplace, whose Plugins are uploaded, therefore always shows null.

The named outcomes are `success`, `in_progress`, `failed_content`, `failed_transient`, `failed_auth` and `failed_limits`. Alert on the four `failed_` values instead of on null, and allow for other strings, since a value the API doesn't yet name is returned as stored.